Rafael maintains a hobby weather-station dashboard. The screens are finished as `.slint` files, but the sensor logic is in Python, and his next job is joining the two. He wondered whether a Claude plugin for interface code would apply to that step or only to drafting new screens.

The `slint` component of Slint AI Plugins, a plugin in the Claude marketplace, is described as covering both. Its listing says to use it "when writing, editing, debugging, or reviewing `.slint` UI code, or wiring it to Rust/C++/JS/Python." UI means user interface. Four of those uses concern the `.slint` code itself, and the last concerns connecting it to another language.

Python is one of the four languages named, alongside Rust, C++ and JS, so Rafael's task falls within the stated purpose. A later review or debugging pass on his `.slint` files would too.